An identity administrator at a university copies Claude Enterprise membership into a spreadsheet, with columns for each person's group and role, and emails it to managers to confirm who should keep access. The list is stale before replies come back.

Two Claude Compliance API integrations gather this information. SailPoint's streamlines identity and access management by aggregating organizational users, groups, and roles. Saviynt's aggregates users, groups, and roles as well, streamlining identity governance for Claude Enterprise with centralized visibility, automated access certifications, and lifecycle management. Saviynt's automated access certifications speak directly to the confirmation emails.

The Compliance API is the interface these platforms build on. The Primary Owner is the only person who can enable it, at Organization settings > API. The administrator then needs an access key, created under Keys with "+Create key", and follows either the SailPoint or the Saviynt setup guide.